More than 600,000 businesses in eight European markets handle their banking and bookkeeping through one platform, and most of them do so without a finance team. These customers are freelancers, solopreneurs, small teams and companies that were only recently created. The platform is Qonto, which Anthropic's customer case study lists as a financial services company of medium size located in EMEA.